**Decision guide: one broad opt-out or a targeted one in Claude Code**

Claude Code offers one environment variable that stops all non-essential traffic and several narrower variables. The defaults below describe a connection through the Claude API.

**You want everything optional switched off together.** Set `CLAUDE_CODE_DISABLE_NONESSENTIAL_TRAFFIC`. It covers all non-essential traffic at once, including session quality surveys (the "How is Claude doing this session?" prompt). It also disables feature-flag evaluation, which can make Remote Control unavailable.

**You want to stop usage metrics.** Choose `DISABLE_TELEMETRY=1`. Metrics are sent by default on the Claude API. This variable has the same feature-flag side effect as the broad one.

**You want to stop error reports.** Choose `DISABLE_ERROR_REPORTING=1`, which leaves feature-flag evaluation alone. First check whether reports are active at all. They are on for Pro, Max and Ultra sign-ins running v2.1.198 or later, in organizations without a zero data retention or HIPAA agreement, and off in other cases.

**You want to block `/feedback` reports.** Choose `DISABLE_FEEDBACK_COMMAND=1`. The command, which sends conversation history to Anthropic, is enabled by default on the Claude API.

**You want to stop something that the broad variable misses.** Two flows continue after `CLAUDE_CODE_DISABLE_NONESSENTIAL_TRAFFIC` is set, and each has its own control:

| Flow | Opt-out |
| - | - |
| WebFetch domain safety check (a hostname lookup against Anthropic's blocklist) | `skipWebFetchPreflight: true` in settings |
| Official plugin marketplace auto-install | `CLAUDE_CODE_DISABLE_OFFICIAL_MARKETPLACE_AUTOINSTALL` |

Skipping the WebFetch check lets the tool try any URL without the blocklist, so add `WebFetch` permission rules if domains need restricting.